**Doesn't Anthropic run server tools in the background while I wait?**

*My assumption: once a response contains a `server_tool_use` block, the API is already working on it, so leaving the async wait call unanswered costs nothing.*

That assumption fails when the block has no result in the response. The Messages API runs a resultless `server_tool_use` or `mcp_tool_use` call when your application sends the next request, and not in the gap before it.

With async tools, you usually leave Claude's wait call unanswered until a slow job finishes. In a `stop_reason: "tool_use"` response that also has such a block, holding the wait call postpones the next request, so the server tool or MCP connector call is postponed with it. Answer the wait call along with the other `tool_use` blocks, and deliver the job's result later.